**State model: the Inference hooks circuit breaker**

Inference hooks let a Claude Enterprise organization's AI security server allow or deny governed requests. The circuit breaker around that server can be understood as a few states and the events that move between them.

**The input: webhook failures.** A webhook failure is an exchange that yields no verdict: a timeout, an endpoint that can't be reached, any status other than 200 (redirects too), or an unparseable or oversized response body. It is never read as a deny. The organization's failure handling setting either blocks the affected request or file or lets it continue without inspection.

| State | What happens | Leaves when |
| --- | --- | --- |
| Enforcing | Anthropic asks the server for verdicts | Sustained webhook failures attributable to the server trip the breaker |
| Tripped, first 3 minutes | The server isn't contacted; failure handling covers every request | Recovery checks begin |
| Tripped, checking | A test prompt is sent at most about once per minute | A valid verdict resets the breaker and enforcement resumes |

**The check.** It is the synthetic prompt that **Test connection** sends, marked by `source.application` equal to `config-test`, signed like all other requests and free of user content. The server should answer it normally, including a server that handles nothing but files. Allow and deny both count as recovery; a webhook failure keeps the breaker tripped and checking goes on.

**Owner actions.** An Owner may switch **Enforce verdicts** on again at any moment. An Owner's configuration changes halt the automatic checks.

**The record.** Each trip writes one `inference_hooks_circuit_breaker_tripped` activity to the Activity Feed. It is the feed's only trace of the tripped window, since per-request Inference hooks activities aren't recorded then.